Claude Platform's beta headers give access to experimental features and new model capabilities during the period before these join the standard API. One case is interleaved thinking (reasoning between tool calls) on Claude Opus 4.5 and Claude Haiku 4.5, where Messages API requests need `interleaved-thinking-2025-05-14`. For these two models the header is only half of the setup, because they interleave solely when the deprecated extended thinking is used as well.